Each franchise of a car-wash chain has its own separate Claude account, and the membership chatbot lets a customer continue a chat at another location. Continued chats on Claude Haiku 5.5 lose the earlier reasoning.

Preserved thinking ties some `thinking` blocks to an account. Blocks from Claude Haiku 5.5, Claude Fable 5.2, Claude Mythos 5.2, Claude Opus 5.6 and Claude Sonnet 5.6 work only in the account that produced them or one linked to it; the two 5.6 models have not yet been observed directly. For the first three, the drop is reported on the Claude API and, where offered, Google Cloud Vertex AI. With the feature's beta header, it looks like this:

```
{"type": "thinking_dropped", "reason": "organization_binding_mismatch", "path": ...}
```

Serving a whole conversation from the original account, or from a linked one, keeps the blocks usable.